A print shop runs its job-queue MCP server on an old desktop under the counter. The owner's nephew, who maintains it, finds that the machine has nothing to issue identity tokens: no cloud VM metadata server and no SPIFFE.

That rules out the recommended programmatic access path for MCP tunnels on Claude Platform (research preview), which requires the host to have an OIDC identity provider. The manual path fits this machine. He starts from a tunnel created in the Claude Console and does three things himself:

1. He gets the tunnel token from the Console.
2. He generates a certificate authority (CA) and a server certificate.
3. He registers the CA in the Console.

Besides Docker and Docker Compose, the manual flow needs `openssl` 1.1.1 or later, so he checks the desktop's version before starting. This flow has no `setup` service.